**Skipping a desktop action does not mean leaving it unanswered**

After one computer action in a turn fails, a hand-written loop around `client.beta.messages.create()` in the Anthropic TypeScript SDK must stop executing that turn's remaining computer toolset actions. It still has to respond to every `tool_use` block it passed over. The response says that the action was not executed and is flagged as an error, in the form of a `tool_result` block whose `tool_use_id` is the skipped block's `id`:

```ts
const content = 'Not executed: an earlier computer action in this turn failed.';
const skipped = { type: 'tool_result', tool_use_id, toolset_name, is_error: true, content };
```